Giving each Claude Managed Agents session its own place to execute tools raises a practical question: what launches all those sandboxes? When they are self-hosted, meaning they run on your infrastructure under the beta self-hosted sandboxes feature, you have three answers. Kubernetes users can rely on the Helm chart. A spawn script is the second option, and the third is the SDK poller.